Priya maintains an internal admin tool in Go for a furniture retailer. One screen has to load an existing support assistant by its ID and save the changes that a manager makes. Her draft of the save route assumed an HTTP PATCH.

With the Anthropic Go SDK (anthropic-sdk-go), the beta resource `client.Beta.Bedrock.Agents` covers both steps on one path. `Get` calls GET /v1/agents/{agent_id}, and `Update` calls POST /v1/agents/{agent_id}, so the change travels as a POST. Each method takes a context, the agent ID as a string, and its own params type.

```go
// getParams:    anthropic.BetaBedrockAgentGetParams
// updateParams: anthropic.BetaBedrockAgentUpdateParams
current, err := client.Beta.Bedrock.Agents.Get(ctx, agentID, getParams)
updated, err := client.Beta.Bedrock.Agents.Update(ctx, agentID, updateParams)
```

Both `current` and `updated` have the type `*anthropic.BetaManagedAgentsBedrockAgent`, so Priya's screen can render either result with the same function.